**Briefing: IG Group's Reported Returns on Claude for Work**

**Subject.** IG Group uses Claude for Work to streamline internal processes across teams and departments. Anthropic's Claude Enterprise case study calls the company a global leader in online trading and financial services.

**Headline results.** The case study lists five outcomes that IG Group saw with Claude:

- Productivity increased by 100% in certain cases.
- Analysts saved 70 hours weekly with AI-assisted analytics and query handling.
- The payback period on the company's AI investment was less than 3 months.
- Speed-to-market showed triple-digit improvements.
- Outsourcing costs were significantly reduced.

**Where the return came from.** Olga Pirog, who leads IG Group's Data and AI transformation team, named three sources of return on investment (ROI): "We achieved full ROI within the first three months, through productivity improvements, speed-to-market gains, and agency cost reductions." She added that in some use cases productivity increased by 100%, which she called "beyond my wildest expectations."

**The marketing contribution.** The case study attributes the triple-digit speed-to-market improvements to IG Group's marketing teams, which use Claude to create content and translate it into various languages. Pirog said Claude's writing and translation capabilities enabled the company to scale globally.

**Reading the numbers.** The 100% productivity figure applies to certain cases or use cases, so it is not a company-wide average. The weekly hours belong to the analytics team, which the case study says saves about 70 hours through AI-assisted workflows and can therefore focus on higher-value analysis. The reduction in outsourcing costs is described as significant, without a stated amount.